**Seeing what is using up context in Claude Code**

*How do I find out what's actually taking space in my session right now? I've only seen example token numbers, and I can't tell whether my CLAUDE.md even loaded.*

Run this at any point in the session:

```
/context
```

Claude Code responds with a live breakdown of your real context usage, grouped by category, along with suggestions for optimizing it. The output also answers your second question, because it shows which CLAUDE.md and auto memory files were loaded. Example token counts are only representative and shift with CLAUDE.md size, MCP servers, and file lengths, so `/context` is the way to get figures for your own session.